**Timeline: a full pass through the nine skills of scientific-problem-selection**

The scientific-problem-selection skill, in the Bio-Research plugin of Anthropic's knowledge-work-plugins repository, lays out a workflow from Skill 1 to Skill 9. Each stage has a listed duration, an output and a detailed file in the skill's `references/` folder.

1. **About 1 week.** Intuition Pumps generates high-quality research ideas in a Problem Ideation Document (`01-intuition-pumps.md`).
2. **3-5 days.** Risk Assessment evaluates feasibility by identifying and managing project risks, giving a Risk Assessment Matrix (`02-risk-assessment.md`).
3. **2-3 days.** Optimization Function defines success metrics in an Impact Assessment Document (`03-optimization-function.md`).
4. **2-3 days.** Parameter Strategy decides what to fix and what to keep flexible in a Parameter Strategy Document (`04-parameter-strategy.md`).
5. **2 days.** Decision Tree Navigation plans execution and evaluation, including decision points and the "altitude dance", in a Decision Tree Map (`05-decision-tree.md`).
6. **2 days.** Adversity Response prepares for failure modes and treats crises as opportunities, producing an Adversity Playbook (`06-adversity-planning.md`).
7. **1 day.** Problem Inversion supplies pivot strategies for getting around obstacles in a Problem Inversion Analysis (`07-problem-inversion.md`).
8. **3-5 days.** Integration & Synthesis pulls the work into a coherent plan, delivered as a Project Communication Package (`08-integration-synthesis.md`).
9. **1-6 weeks.** Meta-Framework orchestrates the complete workflow and results in a Complete Project Package (`09-meta-framework.md`).

This order is not compulsory. Flexibility is one of the framework's design principles, and under it the nine skills work independently, sequentially or iteratively.